**MCP server prompts that name a tool**

An MCP server prompt, a pre-built instruction that clients send to Claude, can refer to a tool by name. The "format" prompt, which rewrites a document in Markdown, does so with this line of its text:

```
Use the 'edit_document' tool to edit the document.
```

Authors should consider how each prompt will work with the tools and resources their server provides.